After importing her memories from another AI assistant into Claude, an architect notices that her project names came through but her vegetarian diet did not.

This can happen by design. Claude's memory focuses on work-related topics to make it more effective as a collaborator, so Claude may not retain imported personal details unrelated to work. Imports are also experimental and may not always be incorporated.

She can add the specific information herself. In the new memory experience (shown by Settings > Memory or a "Generate memory from chats" setting), she goes to Settings > Your Claude and selects "Open" next to Claude's memory, or goes to Settings > Memory in the older Settings layout. There she types the detail into the "Tell Claude what to change" box. Asking Claude in chat to add it is the other option.